Every cell in the review table is "a lead, not a finding", and verification must come before it informs a rep, a schedule or a memo. That reminder is one item in a one-screen summary. The others are the per-column counts of `not_present`, `unclear` and `needs_review` cells that make up the verification workload, the columns with more than 10% of rows flagged during normalization, the location of the output files, and the numbers of documents, columns and completed rows. The summary is Step 6 of `/tabular-review` in the corporate-legal plugin (anthropics/claude-for-legal).